**Q: We're deciding our Claude Enterprise connector list this week. Claude Code's network access is a separate topic we can handle another time, isn't it?**

Better to put it on the same agenda. Claude Code's network reach is defined by allowed domains, which your platform lead sets in Claude Code's managed settings. The mechanism differs from connectors, which give Claude access to applications like a wiki or ticket tracker and are added by an Owner or Primary Owner. The underlying question is the same one, though: what should Claude be able to reach? For Claude Code it is applied to the network. Raise the allowed domains in the conversation where you settle the connector list.